**Full HD screenshots: clicks from Claude's coordinates land off target**

*My code assumes 1920×1080 shrinks to 1568×882.*

On a standard-tier model it becomes 1456×819. For nearly all photos and screenshots the visual token limit sets the size, and the edge limit governs only elongated images like panoramas or tall phone screenshots. Assuming the edge limit throws every coordinate noticeably off. Compute the size with Anthropic's Python reference logic (high-resolution tier: `max_edge=2576`, `max_tokens=4784`):

```python
import math


def count_image_tokens(width: int, height: int) -> int:
    return math.ceil(width / 28) * math.ceil(height / 28)


def resized_size(
    width: int,
    height: int,
    max_edge: int = 1568,
    max_tokens: int = 1568,
) -> tuple[int, int]:
    def fits(w: int, h: int) -> bool:
        return (
            math.ceil(w / 28) * 28 <= max_edge
            and math.ceil(h / 28) * 28 <= max_edge
            and count_image_tokens(w, h) <= max_tokens
        )

    if fits(width, height):
        return (width, height)
    if height > width:
        resized_h, resized_w = resized_size(height, width, max_edge, max_tokens)
        return (resized_w, resized_h)

    aspect_ratio = width / height
    lo, hi = 1, width  # lo always fits; hi never fits
    while lo + 1 < hi:
        mid = (lo + hi) // 2
        if fits(mid, max(round(mid / aspect_ratio), 1)):
            lo = mid
        else:
            hi = mid
    return (lo, max(round(lo / aspect_ratio), 1))
```